Suppose a grant-writing agent has worked through a long brief and its developer is unsure where to divide old material from new. The agent sends thinking blocks back on a model with preserved thinking, so the dividing line has to keep that thinking usable. Keep-tail compaction (Messages API beta on select models, header `compact-2026-09-04`) summarizes messages before a cut and resends the rest word for word. One position that meets the cut condition for valid kept thinking is the end of a request already made. Compact exactly that request's `messages`, and keep everything the history has gained since. In Python:

```python
sent = list(history)  # snapshot of one request's messages
# later, after history has grown:
older, recent = sent, history[len(sent):]
```

Only `older` goes into the compaction request. The returned block is placed ahead of `recent`, which is sent unchanged. Cut position is only one of the conditions for kept thinking.